`curl -I <url>` sorts a Claude Code connection failure with an HTTP MCP (Model Context Protocol) server into three cases:

* **`404` or `405`:** the server is up. Many MCP endpoints answer only POST requests, so either code still confirms the URL is reachable.
* **`401` or `403`:** the server is up and requires authentication. Use the browser sign-in, or for a server that takes a token, like GitHub's, add `--header "Authorization: Bearer <token>"` to the `claude mcp add` command.
* **No response:** check the URL and your network.